**The `←` gesture in vim NORMAL mode (Claude Code v2.1.219)**

`←` on an empty Claude Code prompt opens agent view, the research-preview screen that lists background sessions. With vim editor mode on, v2.1.219 made this gesture work from NORMAL mode as well as INSERT mode, and the footer's `←` hint began showing in NORMAL mode too. Before that release, the gesture and the hint were INSERT-only, and pressing `←` on an empty prompt in NORMAL mode did nothing.